# Code review: an activity logger for TypeScript Agent SDK tool outputs

The submitted logger handles results from three TypeScript Agent SDK tools: `RefreshMcpTools`, `Projects` and `Artifact`.

```typescript
function logRefresh(out: RefreshMcpToolsOutput) {
  for (const e of out) {
    if (e.status !== "refreshed") console.log(`${e.server}: tools lost`);
  }
}

function logProject(out: ProjectsOutput) {
  if ("deleted" in out) console.log("removed");
}

function isOwned(row: { rel?: "mine" | "shared" }) {
  return row.rel === "mine";
}
```

**Comment 1: "tools lost" is wrong.** A `status` of `error` means the re-query failed and the previous tool set was kept. A `not_connected` status means the server has no live connection to query. Only `refreshed` means the new list was applied.

**Comment 2: useful fields are ignored.** Log `error`, the reason for the failure or unavailability. Entries can also carry `toolCount`, the tools now available from that server, and the `added` and `removed` name lists.

**Comment 3: switch on `method`.** `ProjectsOutput` is discriminated on `method`, mirroring the input: `project_info`, `project_read`, `project_search`, `project_write` or `project_delete`. Print the optional `notice`, which any variant can hold.

**Comment 4: test the value of `deleted`.** A `project_delete` result has `path` and a `deleted` boolean, so the key is present even when its value is false. Writes go unlogged too: `project_write` gives `path`, `doc_uuid`, `replaced`, and optionally `present_to_user` and `local_path`.

**Comment 5: `isOwned` fails on default listings.** Rows carry `rel` only when the `Artifact` listing's scope isn't `"mine"`, with `"mine"` for owned artifacts and `"shared"` for those shared with the user. Check the output's `scope` (`"shared"` or `"all"`) first, because default listings omit both fields.